`GET /v1/compliance/apps/projects/{project_id}/attachments` lists a project's current attachments in the Claude Compliance API. It is the call to make after a request for a text project document (`claude_proj_doc_...`) returns a 404 `not_found_error`. Search the returned list for the document; if the document is missing from it, the document was deleted.